An infrastructure engineer maintains two Claude Code policies that the company combines. The higher-ranked one keeps transcripts for 20 days and the lower one says 60. Both also configure ripgrep for the sandbox, each filling in different fields, and she hoped the fields would blend.

With the managed setting `managedSourcesBehavior` set to `"merge"` (Claude Code v2.1.242 or later), neither case blends. `sandbox.ripgrep` and `sandbox.credentials.awsPairs` are taken whole from the highest source that sets them, without combining entries or fields from lower sources. Taking those two whole requires Claude Code v2.1.257 or later. She should put the complete value in the higher source.

Strings, numbers and Booleans that no other merge rule covers, such as `cleanupPeriodDays` and `model`, take the value from the highest source that sets them. Her `cleanupPeriodDays` therefore resolves to `20`.